A greenhouse-monitoring agent on Claude Managed Agents uses one sensor-vendor key against a readings host and an alerts host. Its developer asks which setting limits destinations and which keeps the key out of payloads.

A vault credential of type `environment_variable`, whose secret replaces a sandbox placeholder as requests leave, has a separate control for each question. `networking.allowed_hosts` names the hosts a substituted request can target. `injection_location`, shaped `{header: bool, body: bool}`, names the parts of the request that receive the secret.

```json
{
  "networking": {
    "type": "limited",
    "allowed_hosts": ["readings.vendor.example", "alerts.vendor.example"]
  },
  "injection_location": { "header": true, "body": false }
}
```

Both fields sit inside `auth` and work independently. The location setting covers every allowed host, so here both hosts receive the key in headers and neither receives it in a body. Turning `body` on would enable it for both.